**Targeting a plugin's MCP tool in a rule or matcher**

A permission rule or hook matcher in Claude Code has to spell out the tool's full name when the tool belongs to a plugin's MCP server. Suppose `my-plugin` declares a server named `db` that offers a `query` tool, and a hook should run when Claude calls it. Matching on `db` alone never triggers the hook. The matcher needs all three names combined:

```json
"matcher": "mcp__plugin_my-plugin_db__query"
```

Every such tool follows the template `mcp__plugin_<plugin>_<server>__<tool>`.